**Worked example: reading a retro prompt clause by clause**

The prompt below asks Claude Cowork for a sprint retro and an on-call handoff, the note that briefs the next on-call rotation.

```
Read the just-closed Linear cycle and two weeks of #team-platform and #oncall-platform. Write the sprint retro (shipped, slipped with reasons, themes worth discussing) and a separate on-call handoff (open alerts, toil, what the next rotation should watch). Pull quotes where they help. Keep each section to what's discussable in a 30-minute meeting.
```

Four of its clauses do most of the work.

**"The just-closed Linear cycle and two weeks of #team-platform and #oncall-platform."** This pairs complementary sources. Linear tickets say what moved, and Slack says why it moved or didn't. Together they give the whole story.

**"Slipped with reasons."** A retro is about why things happened, not about the list of items. Asking for the reason behind each item forces synthesis rather than an inventory.

**"A separate on-call handoff."** The word "separate" matters. The retro feeds a conversation and the handoff is an operational document, so combining them buries both. Each also gets its own contents in parentheses: shipped, slipped and themes for the retro; open alerts, toil and watch items for the handoff.

**"What's discussable in a 30-minute meeting."** This is a length limit expressed as meeting time. A length budget rules out the exhaustive list and brings forward the items worth talking about.

A team adapting the prompt changes the channel names to its own and keeps these four elements.